**Is the pass-rate drop with Claude Haiku 5.5 subagents real, or an artifact of how Anthropic's coding benchmark was scored?**

Some of each. On that Claude Managed Agents benchmark, Claude Opus 5.5 orchestrating Claude Haiku 5.5 subagents with a delegation prompt passed 4.2 percentage points fewer attempts than Claude Opus 5.5 alone, all at `medium` effort. The evaluation voided an attempt, counting it as a failure, when it could not confirm that its safety checks saw every step. Voids hit only subagent configurations: 72 of 2,010 attempts with the prompt, 57 in one run.

Rerunning that configuration's part of the affected run gave a 3.6-point gap (1.0 to 6.3). Dropping safety-stopped and voided attempts on both sides gave 1.7 fewer (4.4 fewer to 1.1 more). The evaluation's rules explain part of the loss, though not all.